`cache_control` should stay off a client toolset entry (`computer_toolset_20260801` or `browser_toolset_20260801`) whose members use `defer_loading` in the Claude Messages API. The property marks a prompt-cache breakpoint, and deferred definitions, which tool search loads on demand, are not part of the cached prefix. Put the breakpoint on a non-deferred tool instead. When the members are not deferred, `cache_control` is an optional field that goes on the toolset entry only.